**Which Cowork plugin components are Markdown and which are JSON? And where does each go?**

Anthropic's create-cowork-plugin skill sorts them into two groups. Three types are Markdown with YAML frontmatter: skills at `skills/*/SKILL.md`, agents at `agents/*.md`, and legacy commands at `commands/*.md`. Two types are JSON: MCP servers, defined in `.mcp.json`, and hooks, defined in `hooks/hooks.json`. That covers only the location and format of each component in a Claude Cowork plugin. The detailed schema for every component type is kept in the skill's own file `references/component-schemas.md`.